**Briefing for Greenhouse administrators: what Claude can manage through the connector**

The Greenhouse connector in the Claude marketplace uses the official Greenhouse MCP server to give Claude access to a Greenhouse recruiting workspace. Beyond day-to-day recruiting, its listing describes capabilities that touch configuration, approvals and reporting.

**Organization setup.** The listing uses two verbs for this area. Claude can manage users, job permissions, departments, offices and custom fields. It can look up roles, sources, referrers, email templates, close and rejection reasons, and pay inputs.

**Bulk changes.** Several of the server's tools carry a `bulk_` prefix. For user accounts, these include `bulk_update_users`, `bulk_activate_users`, `bulk_deactivate_users` and `bulk_revoke_permissions_users`. Departments and offices are covered by `bulk_update_departments` and `bulk_update_offices`. Other bulk update tools include `bulk_update_openings`, `bulk_update_custom_field_options` and `bulk_update_blocked_spam_sources`.

**Offers and approvals.** Offers can be created and updated through the server. Claude can also run approval flows and manage approver groups, so both the flows and the groups of people who approve are within its reach.

**Reporting and compliance.** Under this heading, the listing says that Claude can pull EEOC and demographic data, AI opt-out statuses and rejection details for reporting.

Rejection information shows up in two of these areas. The rejection reasons are among the items that Claude looks up under organization setup, and rejection details are among the data that it pulls for reporting.